"What am I supposed to send back?" asks a developer at a print shop. Her proof-checking agent asked to run a shell command, and a few minutes later its session went idle with the stop reason `requires_action`. She has begun writing code to return a fake result.

No reply is due from her. In self-hosted Claude Managed Agents, built-in tools such as `bash` are executed by a worker that serves the session's environment, and these calls normally don't pause anything. When no worker takes a call for about 3 minutes, the session pauses until a worker returns the result. Her client keeps the event stream open, and the turn continues once a worker runs the call. The server can close a stream after 10 minutes without events. Custom tool calls and tool confirmation requests are the cases that only her code can answer.